A client tool, in the Claude Messages API, is a tool that your own code runs. Claude can call one in the same group of parallel tool calls as a server tool such as `web_search`. In that case the API holds back the server tool so that your tools can run first, and the response has `stop_reason: "tool_use"`. The held call stays in `content` as a `server_tool_use` or `mcp_tool_use` block. Its lack of a result block is the one indication that it is waiting, since nothing else in the response marks it.